In the ELA worksheets of the `k12-lesson-differentiation` skill, task scaffolds appear only on the Below tier, with at most one scaffold block placed directly above each task. They fade according to rule R7. Task 1's block may combine a primary and a secondary scaffold if the two are genuinely different modes. Task 2 gets one lighter scaffold. Task 3 and later tasks get none, and the skill describes that absence as "intentional and silent", so the worksheet does not remark on it.